**Q: I'm building a little widget that tags app reviews as thumbs-up or thumbs-down while the user waits, so it has to feel instant. Is there a Claude model for that sort of thing?**

That job matches Haiku. On the Claude API, `claude-haiku-5-5` is meant for simple, speed-critical tasks, and positive/negative classification is a typical one. It costs $0.10 per 1M input tokens and $0.50 per 1M output tokens, so 10M input tokens of reviews cost $1.00 on the input side.

Keep Haiku to that kind of work only. If the widget grows into something beyond quick labeling, choose again: `claude-opus-5-6` is the default for most tasks, and `claude-sonnet-5-6` is the pick for high-volume production workloads.